**Q: I assumed Claude Approvals could only look at file paths and the checks Anthropic ships. Can it judge something specific to our team, like how risky a change is?**

It can, through a custom classifier. You write your own question about a pull request, and a Claude model answers it. A question such as "How risky is this change to ship?" works, with answers like `low`, `medium`, and `high` for the model to pick from. A rule in your policy can then depend on that answer.

You don't have to merge a classifier to see how it judges: test it on past pull requests first. Each run that calls a model is billed to your organization's usage credits. Claude Approvals is in public beta for Team and Enterprise organizations.